**Our Compliance Access Key covers the parent organization, so listing plugins returns the whole tree in one call, right?**

No. A read call to the Admin API's Plugins API covers exactly one organization, even with a parent-wide Compliance Access Key. By default, such a key reads the linked organization in which it was created. To target another linked organization, add the `organization_id` query parameter, set to that organization's UUID or to its `org_`-prefixed ID. The Connectors API's read endpoints (beta for Claude Enterprise, unavailable with HIPAA readiness enabled) treat the parameter identically:

```bash
curl --fail-with-body -sS \
  "https://api.anthropic.com/v1/organizations/connectors?organization_id=91012d09-e48b-438e-a489-1bebfd8fa6f9" \
  -H "x-api-key: $ANTHROPIC_COMPLIANCE_ACCESS_KEY" \
  -H "anthropic-version: 2026-10-21" \
  -H "anthropic-beta: ce-connectors-2026-09-16"
```

Both APIs accept the key while the Compliance API is on and the key has `read:compliance_org_data`.